**The `messages` list of a second Skills turn**

`messages` in a follow-up Agent Skills request to the Claude Messages API holds three entries: the original user message, an assistant message made from the first response's text blocks joined with `"\n"`, and the new question. Execution state travels separately, in the reused `container.id`, which is sent with `skills` and the code execution tool.

```python
response2 = client.messages.create(
    model="claude-opus-5-6",
    max_tokens=4096,
    container={
        "id": response1.container.id,
        "skills": [{"type": "anthropic", "skill_id": "xlsx", "version": "latest"}],
    },
    messages=[
        {"role": "user", "content": "Create a sample sales dataset and analyze it"},
        {"role": "assistant", "content": "\n".join(
            block.text for block in response1.content if block.type == "text")},
        {"role": "user", "content": "What was the total revenue?"},
    ],
    tools=[{"type": "code_execution_20250825", "name": "code_execution"}],
)
```